Access Transparency on Claude Platform on AWS works at the workspace level. The feature records access to your data by Anthropic personnel, for everything it covers. When you run Enterprise Frontier Safeguards (EFS), Anthropic's beta Zero Data Retention offering, on Claude Platform on AWS, Access Transparency turns on for one workspace at a time, so having it on in one workspace does not mean the others have it.